**Where to put a skill that every package needs**

PR conventions and deploy checklists apply across a monorepo, so they should be available no matter where a developer starts Claude Code. To get that reach, store such shared skills (on-demand instructions written in a `SKILL.md` file) in the repository root's `.claude/skills/`. Skills tied to a single area's stack live instead in that area's own folder, such as `packages/api/.claude/skills/`.